Threshold compaction stays off in the Claude Messages API until a request asks for it. Opting in takes two pieces: the `compact_20260112` strategy inside `context_management.edits`, and the beta header `compact-2026-01-12`. With those in place, the API summarizes older context when input reaches 150,000 tokens, the default trigger. In the Python SDK the two pieces are passed to `client.beta.messages.create`:

```python
betas=["compact-2026-01-12"],
context_management={"edits": [{"type": "compact_20260112"}]},
```